With a week to choose a vendor for isolated code execution, the lead of a survey-analysis product wants to shortlist companies that already explain how to connect a Claude agent.

The relevant feature is self-hosted sandboxes in Claude Managed Agents, currently in beta. It moves the agent's tool execution out of Anthropic-managed cloud sandboxes and into infrastructure you control, served by a worker process. These providers are among those that publish their own integration guides:

- Blaxel: `https://docs.blaxel.ai/Tutorials/Claude-Managed-Agents`
- Daytona: `https://www.daytona.io/docs/en/guides/claude/claude-managed-agents`
- E2B: `https://e2b.dev/docs/agents/claude-managed-agents`
- Modal: `https://github.com/modal-labs/claude-managed-agents-modal-sandbox`
- Namespace: `https://namespace.so/docs/integrations/claude`
- Superserve: `https://docs.superserve.ai/integrations/managed-agents/claude-managed-agents`

The lead can read each guide while comparing vendors. A vendor missing from the list is still a candidate, because a worker can be built on any sandboxing platform.